**The MCP client in the full flow with Claude**

The MCP client, which connects an application to a Model Context Protocol (MCP) server, is used twice when the application answers a question with Claude and a tool is needed:

1. The code uses the client to get the available tools.
2. The tools are sent to Claude along with the user's question.
3. Claude decides to use a tool.
4. The code uses the client to execute that tool.
5. The result is sent back to Claude, which then responds to the user.